**Q: My understanding is that `McpAgent` takes care of the transport, so the tool-design advice I already follow doesn't change on Workers. Is that accurate?**

It is. The Cloudflare Workers reference in the `build-mcp-server` skill (Anthropic's mcp-server-dev plugin) describes `McpAgent` as Cloudflare's wrapper for an MCP server. It handles the streamable-HTTP transport, session routing, and the plumbing for Durable Objects, which it uses to hold session state. Your own code only touches `this.server`, and that object is the same `McpServer` class that comes from the SDK. For that reason, everything in the skill's `tool-design.md` and `server-capabilities.md` reference files applies unchanged to a server running on Workers.